The PlaceCall plugin, listed in the Claude marketplace, places real outbound phone calls to US businesses on a user's behalf. It returns a structured result with three parts. The first is whether the task was completed, the second is what the business said, and the third is a transcript of the call.